`approval.status` is a required enum field in the geometry estimate contract of Anthropic's claude-for-manufacturing plugin, published in the GitHub repository anthropics/claude-plugins-official. A geometry estimate describes a part as the plant would make it, read from the customer's drawing, and the `quote-build` skill derives hours from it. The field accepts exactly three values: `draft`, `confirmed` and `declined`. In YAML it sits under the `approval` object:

```yaml
approval:
  status: draft
```